`start_page_number` and `end_page_number` give the page range in a `page_location` citation, which the Claude API returns for PDF documents. The start page is 1-indexed. The end page is exclusive, which means it is one past the last cited page.

```json
{
  "type": "page_location",
  "cited_text": "The exact text being cited",
  "document_index": 0,
  "document_title": "Document Title",
  "start_page_number": 1,
  "end_page_number": 2
}
```

The object also carries the document's index and title, plus `cited_text`, which doesn't count toward output tokens.